A competitive-intelligence specialist wants to check which filters are used to find trials related to the one she is forecasting, and she needs to know which file to open.

In Anthropic's Clinical Trial Forecast skill, that file is registry/queries.json, which lists each group's queries. It serves the registry search step, and that step applies only to runs with an outside registry route, meaning an allowed registry connector or web fetch of the registry's API.

Every query has two parts. Its params hold the filters: condition or intervention, status, phase, study_type, and advanced_query, which is written in the registry's AREA[...] syntax. It also has a ready-made api_url, the address to fetch when the search goes through web_fetch. Reading the params shows her what each group's search asks for.